An extension that a Claude Team or Enterprise organization has withdrawn can still be running in Claude Desktop on members' computers. Installed copies remain where they are after the withdrawal, and as long as the desktop extension allowlist is off they go on working. What gets removed is the uploaded extension in the organization itself. The action with this effect is found in **Organization settings > Connectors**, under the row's three-dot menu, requires confirming, and is named **Delete**.